Marta maintains a scheduling app with two colleagues. One reviewer reading her branch usually catches logic bugs but rarely has time for stale comments, thin tests and swallowed errors too. She wants several focused reviews instead of one general pass.

The PR Review Toolkit plugin provides a command for this:

```
/pr-review-toolkit:review-pr
```

It runs a comprehensive pull request review using multiple specialized agents, and each agent focuses on a different aspect of code quality. The plugin bundles 6 review agents, which together cover code comments, test coverage, error handling, type design, code quality and code simplification. If Marta wants to read the instructions behind the command, they are in the file `plugins/pr-review-toolkit/commands/review-pr.md` of the GitHub repository anthropics/claude-plugins-official.